**Pairing session: two developers shrink a request for Claude Opus 5**

Mara and Deniz were wiring a warehouse assistant to the Claude API with strict tool use, the part of structured outputs that holds tool inputs to their schemas when a tool sets `strict: true`. Their request to `claude-opus-5` came back with `Schema is too complex for compilation.`

**Deniz:** We only have four strict tools. Isn't the cap far higher?

**Mara:** On Claude 5.5 and earlier it's 20 strict tools per request, and our non-strict ones aren't counted at all. Tool count isn't our issue. How many optional parameters does each tool have?

**Deniz:** Six each. That seems small.

**Mara:** Per tool, yes. The limit is 24, and it's added up over all strict tool schemas and JSON output schemas in the request. Anything left out of `required` counts. Four times six puts us exactly at 24.

**Deniz:** So if we stay at or under 20 strict tools, 24 optional parameters and 16 union-typed ones, we're safe?

**Mara:** Those are the published limits. Additional internal limits apply with them, so the three numbers aren't the whole story.

**Deniz:** What do we change?

**Mara:** Move parameters into `required` wherever we can. That's the remedy both for this error and for reaching the optional limit. Every optional parameter roughly doubles a portion of the grammar's state space.

**Deniz:** Our `quantity` field is optional because it's normally 1.

**Mara:** Then it always has a reasonable default. Make it required and have Claude write the 1 explicitly.

```json
{
  "type": "object",
  "properties": {
    "sku": { "type": "string" },
    "quantity": { "type": "integer" }
  },
  "required": ["sku", "quantity"],
  "additionalProperties": false
}
```